The support lead at a furniture retailer wants a screen that shows text conversations across the whole company account and can open a single message. Her developer, Lin, needs to know how Zoom Phone organizes them.

At account level, the Zoom Phone API reads SMS through sessions. The Zoom plugin for Claude lists four `GET` operations for this in `phone.md`:

```
GET /phone/sms/sessions                                    accountSmsSession
GET /phone/sms/sessions/{sessionId}                        smsSessionDetails
GET /phone/sms/sessions/{sessionId}/messages/{messageId}   smsByMessageId
GET /phone/sms/sessions/{sessionId}/sync                   smsSessionSync
```

The first gets the account's SMS sessions. The second gets the details of one session, the third gets one SMS by its message ID, and the fourth syncs SMS by session ID. Lin notes that the path for a single message holds both a session ID and a message ID, so the screen has to keep both values.